In a headless run of the claude-api skill's `latency-optimize` workflow, which cuts time per completed task for a Claude API application, the agent may still need a decision such as the cost limit, yet find no structured-question tool to call. It then asks short questions singly, or names its assumption and continues when the user asked it not to wait. The missing tool is `AskUserQuestion`, normally used to offer concrete options for a decision, and its availability cannot be taken for granted.